**I've built plenty of web OAuth flows, but for an app running inside Zoom I gather it's better to authorize the user without sending them out to a browser. Is that correct?**

Yes. The zoom-apps-sdk skill in the partner-built Zoom plugin for Claude recommends In-Client OAuth, which you trigger with `zoomSdk.authorize()`. It calls this the best user experience for a Zoom App, and the reason it gives is that no browser redirect is involved.

The web redirect flow that you already know still has one job. According to the skill, you should fall back to it only for the initial install from the Zoom Marketplace. For everything else, use `zoomSdk.authorize()`. The skill's In-Client OAuth example, `examples/in-client-oauth.md`, covers the flow with PKCE, along with token exchange and storage.